Of twelve old Slack channels that a veterinary-clinic chain's developer tried to clear from Claude, eleven went through and one came back with status `400`. Her script's only error handling is to print the code and move on.

For a channel removal request in the Claude Tag API, which is in beta for Claude Enterprise organizations only, a `400` points to the channel removal rules. They are part of the Claude Tag channel and workspace rules, a reference that covers setup, removal, and Enterprise Grid rules. The developer should compare the twelfth channel against them.

Failures other than `400` have a different starting point, the Claude Tag API troubleshooting guide. A more useful script branches on the status: it flags `400` as "check the channel removal rules" and sends every other failure to troubleshooting.